**Q: If Claude Security skips my vendored folder, does that count as the scan failing, and will I even be told?**

You are told, and it isn't treated as a failure. The Coverage section of `CLAUDE-SECURITY-RESULTS.md`, the report from the Claude Security plugin for Claude Code, states what was examined and what was not. It names every area deliberately left out and why, using `coverage.skippedComponents`, where each entry carries the omitted paths and a one-line reason such as vendored, generated or documentation. The plugin's report spec says "a directory skipped on purpose is disclosure, not failure" and requires the reason rather than letting the area silently vanish. It credits Coverage with making the rest of the report trustworthy, since "a reader who knows what you did not look at can calibrate everything else."